While prototyping a newsletter summarizer, a developer wants a quick shell check that a plain HTTP request reaches Claude. She is signed in through the `ant` CLI, Anthropic's command-line client, and has no API key to paste.

Her login can supply the credential. `ant auth print-credentials --access-token` prints the bare OAuth access token of the named or active profile (stored login), ready for command substitution in a Claude API call:

```sh
curl https://api.anthropic.com/v1/messages \
  -H "Authorization: Bearer $(ant auth print-credentials --access-token)" \
  -H "anthropic-version: 2026-10-21" \
  -H "content-type: application/json" \
  -d '{"model": "claude-opus-5-6", "max_tokens": 1024, "messages": [{"role": "user", "content": "Hello"}]}'
```

This sends "Hello" to `claude-opus-5-6` with `max_tokens` at 1024. The token belongs in `Authorization: Bearer`, whereas API keys use `x-api-key`. Other raw-HTTP scripts can take the token the same way.